Writing in PHP, the developer of a school lunch menu planner on Claude Managed Agents (beta, header `managed-agents-2026-04-01`) keeps a list of hostnames that the agent's cloud sandbox may reach. Networking is `limited`. When code inside the sandbox calls the Claude API and gets 403 with `Access restricted by network policy. Contact IT Administrator.`, he lengthens the list, and the error stays.

That list is the environment's `allowed_hosts` setting, written `allowedHosts` in PHP and Java and `AllowedHosts` in C# and Go. No entry in it clears this failure, because the Claude API itself sends the 400 and 403 errors that restrict calls from `limited` sandboxes. The request has to be made from somewhere other than the sandbox, so he moves the call out of the sandbox code.